**Editing one setting without losing the rest of an agent's tools**

Changing a single permission policy on an agent still means resending all the tool configuration that should survive. Imagine an agent with one tool switched off through a per-tool entry. A developer sends an update containing only the toolset's new policy, and that tool can now become enabled. The cause, in the Claude Managed Agents beta on Amazon Bedrock, is that an update replaces the agent's `tools` field (`Tools` for C# and Go) with what was sent.